**I've always assumed SOX scoping is purely about balance size. Does the audit-support skill in Anthropic's finance plugin see it that way too?**

It doesn't. Alongside its quantitative factors, the skill lists five qualitative ones that make an account significant for SOX 404 scoping. Complex accounting is one, with revenue recognition, derivatives and pensions as examples. Susceptibility to fraud is another, and the skill names cash, revenue and related-party transactions. A history of prior misstatements or audit adjustments also counts, as does significant management judgment or estimates. The last factor is a new account or a significantly changed process.